**Do I really need to chase Legal and Finance for all our company details a second time? Anthropic already approved us, but this vendor link looks like a fresh application.**

No. A company that already has Anthropic's approval doesn't repeat the application when a software vendor sends it a link for zero data retention or Enterprise Frontier Safeguards (in beta). The linking part is still required, so the path is:

1. Open the vendor's link, which leads to the Verification Portal (Anthropic's site for applying to programs), and sign in to your company's organization.
2. Link that organization to your user profile at the vendor by clicking **Link profile**.
3. Skip the application and continue to the finish setup step.